An escape-room puzzle workshop built on the Claude API treats condensing as a one-off maintenance job. Its Python code opts into the beta for that single call and then hands the result back to the normal chat loop, which passes no beta at all.

That loop needs fixing. With on-demand compaction (beta), Claude returns a signed `compaction` block containing a summary, and the block travels at the front of `messages` from then on. The `compact-2026-09-04` beta header is required on the summarization request and again on each later request that includes the signed block. In the Python SDK, the follow-up turns therefore keep the same `betas` argument:

```python
response = client.beta.messages.create(
    model="claude-opus-5-6",
    max_tokens=16000,
    betas=["compact-2026-09-04"],
    messages=history,  # begins with the signed compaction block
)
```

The header stays for as long as `history` carries the block.